**Telling the Claude API which RBAC Group to return**

To choose the group that Get RBAC Group returns, a caller puts the group's ID, as a string, in the last segment of the request URL. With the ID stored in a shell variable, the address looks like this:

```
https://api.anthropic.com/v1/organizations/rbac_groups/$RBAC_GROUP_ID
```

That final segment is the path parameter `rbac_group_id`, and this Claude API endpoint has no other path parameter. Claude Enterprise organizations are the only ones with access to the RBAC Groups API.